Claude's bash tool has a definition whose input token cost depends on the model generation.

| Models | Additional input tokens |
| --- | --- |
| Claude 4.7 and later, Claude Mythos Preview | 325 |
| Claude 4.6 and earlier | 244 |

This amount comes on top of the per-model tool use system prompt, which the Claude API includes whenever any tool is present. Further tokens are consumed by command outputs on stdout and stderr, by error messages and by large file contents.